**Decision Guide: Which Valuation Multiple Fits the Company?**

This guide follows the valuation reference of the initiating-coverage skill, part of the equity-research plugin in Anthropic's anthropics/financial-services repository. It applies to trading comps, the method that values a company from the public-market valuations of similar companies. EV means enterprise value, EBIT is earnings before interest and taxes, and EBITDA is EBIT before depreciation and amortization (D&A) are deducted.

- **Is the company early-stage, high-growth or unprofitable?** EV/Revenue suits it, with tech and pre-profit biotech as examples. On the equity side, P/S (Price/Sales) is meant for unprofitable companies.
- **Is the business capital-intensive?** EV/EBITDA is a good fit for industries such as manufacturing and telecom. It is also the most common enterprise value multiple.
- **Does D&A vary significantly?** EV/EBIT is useful in that case.
- **Is the company profitable, with a stable capital structure?** P/E (Price/Earnings) fits, as in consumer and retail. It is the most widely used equity value multiple.
- **Is it a financial institution?** P/B (Price/Book) is good for these companies, and it is the sector-specific multiple for banks.
- **Is it in oil and gas or in media?** The sector-specific choices are EV/Production for oil and gas and EV/Subscriber for media.

A second decision is the period. The reference has multiples calculated both for the Last Twelve Months (LTM), which looks backward, and for the Next Twelve Months (NTM), which looks forward, and it marks NTM as the preferred basis.